**Does Claude Tag's proxy see inside HTTPS traffic? One of our CLIs pins its server certificate.**

For some hosts it does. Agent Proxy, which applies the domain entries (allow and block rules) in Claude Tag Bundles, decrypts requests in two cases. The first is requests to the hosts of an allow entry. The second is a block entry that covers only some methods or paths of a host, which makes the proxy decrypt requests to the rest of that host.

Decryption breaks certificate pinning and client certificates, so your CLI can fail if its host falls into either case. Consider this before adding either kind of entry through the Claude Tag API, which is in beta for Claude Enterprise organizations only.